Every time Tobias opens a new Claude Code conversation in VS Code on an inherited billing codebase, he wants Claude to explore the code before touching anything. He has been switching by hand each time and sometimes forgets.

The Claude Code VS Code extension has a setting for this. A permission mode controls what Claude may do without asking, and `claudeCode.initialPermissionMode` pins the one that conversations start in. Tobias sets it to `plan` in his VS Code user settings; remote settings work as well. The accepted values are `default`, `manual`, `acceptEdits`, `plan`, and `bypassPermissions`.

One value is missing on purpose: the setting doesn't accept `auto`. A colleague who wants conversations to begin in Auto, where a classifier model reviews actions in her place, should leave `claudeCode.initialPermissionMode` unset and choose **Auto** once from the mode indicator at the bottom of the prompt box.